A solo maintainer porting an open-source project does not want to sit at the terminal recompiling after every batch of fixes. The survey build prompt in Anthropic's Claude Code Migration Kit (`05-survey-build.md`) prefers a script for this job, `scripts/build_daemon.sh`, as the referee that runs the build. The human starts it once:

```
./build_daemon.sh --cmd "[build command]"
```

He replaces `[build command]` with his project's own build command. From then on, the daemon reruns the build whenever the tree changes, and each round's output lands in a numbered file, `migration/build-output-rN.txt`. The fixers, the agents that patch compile errors, consume those numbered output files and never run the compiler themselves. His own part in the build comes down to that single launch.